**Seven checks in the portfolio-rebalance-review data-sanity gate**

The data-sanity gate of the portfolio-rebalance-review skill, in Anthropic's Claude for Financial Advisors plugin, examines holdings data with seven checks: Temporal, Magnitude, Aggregation, Reconciliation, Completeness, Staleness and Duplication. Reconciliation compares the holdings total with the reported portfolio value. When any of the seven trips, the skill requires Claude to say so explicitly and to state which downstream conclusions, such as drift % or performance %, rest on the suspect figure. The aim is that a bad mark never flows silently into the drift table.